# The duties an app operator keeps

Handing the invoice to a customer leaves several obligations with the company that runs the app. In Linked billing, a beta feature of Claude Platform OAuth, Anthropic charges marked Claude API requests to the customer's own Claude organization. The operator accepts the Linked Billing Beta Terms when creating the OAuth app, and three duties remain on its side.

## Billing only directed usage

A customer may be charged for the Claude usage that they and their users cause in the product. A user at the customer asking for a report summary qualifies. An engineer at the operator comparing prompts, running an evaluation, or serving a different customer does not. The Claude API has no way to check the difference, so correct marking is the operator's responsibility.

## Knowing whom not to offer it to

Customer-billed requests run in the operator's organization, under the operator's data retention and encryption keys. Protections arranged for the customer's own organization don't extend to them:

- zero data retention (ZDR)
- a business associate agreement (BAA)
- customer-managed encryption keys (CMEK)
- an IP allowlist

An operator must not offer Linked billing to a customer that needs HIPAA, FERPA, or customer-managed encryption key coverage for this usage.

## Providing support

The operator handles every question about the app, and that includes questions about the Claude usage billed to the customer. Anthropic's part is two pages in the customer's Claude Console: the approval page and the Linked platforms page. All other questions go to the operator, which should tell customers how to reach it.